Switching off a lamp produces nothing worth reporting. A smart-home assistant built on the Claude API has been inventing placeholder strings like "done" because its developer assumed every tool reply needs a body.

It doesn't. `content` in a `tool_result` block (the block that answers Claude's `tool_use` request) is optional, so an empty result has only `type` and `tool_use_id`:

```json
{
  "role": "user",
  "content": [
    {
      "type": "tool_result",
      "tool_use_id": "toolu_01A09q90qw90lq917835lq9"
    }
  ]
}
```

When a tool does have output, `content` takes either a plain string or a list of content blocks of type `text`, `image`, `document` or `search_result`. The thermostat tool can return a string, and the doorbell tool can return a list with an image. Results for computer use and browser use member tools are narrower: `text` and `image` only, plus one `browser_state` block for browser use.